Every 29 minutes, or 1740000 milliseconds, is how often Claude Code refreshes dynamic OpenTelemetry headers unless told otherwise. A shorter or longer refresh period is chosen by supplying a different millisecond count in an environment variable, either in the shell or under the `env` key of a settings file. That variable is `CLAUDE_CODE_OTEL_HEADERS_HELPER_DEBOUNCE_MS`, shown here at 15 minutes:

```json
{
  "env": {
    "CLAUDE_CODE_OTEL_HEADERS_HELPER_DEBOUNCE_MS": "900000"
  }
}
```